**The empty-string pagination cursor in MCP**

An empty string (`""`) is a valid pagination cursor in the Model Context Protocol (MCP). The 2026-07-28 revision of the MCP specification clarified this point in PR #1942 and attached a rule for clients: they MUST NOT treat an empty-string cursor as the end of results. The clarification was one of the minor changes since the 2025-11-25 revision.